Vault and credential webhooks in Claude Managed Agents (beta) notify a subscriber about lifecycle changes to vaults, which are per-user credential collections, and to the credentials inside them. The events include `vault.archived` and `vault.deleted` at the vault level, and `vault_credential.archived`, `vault_credential.deleted` and `vault_credential.refresh_failed` at the credential level. The last one is specific to `mcp_oauth` credentials that cannot be refreshed. These five are not the complete list of webhooks.